**Changes to Claude usage limits**

Claude usage limits are not permanent. Anthropic may adjust them at its discretion in order to manage capacity and ensure fair access for all users. Such adjustments can take the form of weekly and monthly caps, or of limits on the use of models and features. Anthropic also does not guarantee uninterrupted service for Claude.